Listing every prospect in a call list, adding a single prospect and updating many prospects in one batch are three tasks that share one path in the Zoom Auto Dialer API. Their operation IDs are `ListAllProspectsInCallList` (GET), `CreateProspect` (POST) and `UpdateProspects` (PATCH). The Auto Dialer reference in the Zoom plugin for Claude gives that path as `/dialer/call-lists/{callListId}/prospects`.